The `trade-study-report` skill in the Claude for Manufacturing plugin consumes a manifest of CAD variants in an exact shape, and `design-space-explore` has to produce its handoff in that shape. At the point of emitting output, `design-space-explore` therefore has Claude load the shared contract where the shape is defined, which it references by the relative path `../../shared/contracts/variant-manifest.md`.